**An API key pasted somewhere public**

Whoever finds a leaked Claude API key, or a Workload Identity Federation access token, will probably try it from their own network. An organization that sends requests from fixed public IP addresses under its control can have such attempts refused on covered Claude Managed Agents (beta) endpoints, among them agents, sessions, and vaults. Misuse on those endpoints becomes much harder. The setting is IP allowlisting (beta), which for Managed Agents is limited to the first-party Claude API.